**Q: I'm moving a project from the Messages API to Claude Managed Agents. Do I carry over my web fetch tool definition, fetch limit and citation settings included?**

No, the two products handle it differently. In Managed Agents, web fetch is already on by default in the agent toolset, so there is nothing to switch on. It comes without `max_uses` (the limit on fetches in a turn), `citations` or `cache_control`, so those three settings do not carry over.

The Messages API is opt-in. Claude can retrieve webpages and PDFs there only when the request's `tools` include a `web_fetch` tool, as in this Python SDK argument:

```python
tools=[{"type": "web_fetch_20260318", "name": "web_fetch"}]
```